Claude Code's handling of unreadable managed settings changed in Claude Desktop v1.46388.1 (2026-09-04), a breaking change for third-party (3P) deployments. Claude Code began refusing to start, and naming the source, when it could not parse a device's `managed-settings.json` file, a drop-in, the device-management plist, or the Windows policy registry value. Previously, sessions ran without those settings. Sessions on that device will not start until the file or value is fixed or removed, so administrators should check that these sources parse before rolling out this version.